**Q: I'm new to Arcjet. Is the security-analyst in its Claude plugin meant for watching traffic and looking into threats, as the name suggests?**

Yes, and it does a little more than that. The security-analyst included in the Arcjet plugin for Claude is described in the marketplace listing as an Arcjet security analyst with four duties: it monitors traffic, investigates threats, manages remote rules and provides security recommendations. It does this work using the Arcjet MCP server, together with the Arcjet CLI, Arcjet's command-line tool. The plugin lists it separately from skills such as `arcjet`, which adds Arcjet security protection to HTTP routes, AI agent tool calls, MCP servers, background jobs and queue workers.